The `error_code` on a `plugin_errors` entry identifies why a plugin would be skipped, according to a Claude Plugins API plugin marketplace validation report. Six values mean the same request should be retried later:

- `marketplace_host_rate_limited`
- `marketplace_host_server_error`
- `marketplace_host_timeout`
- `marketplace_host_unreachable`
- `marketplace_repo_access_denied`
- `marketplace_sync_transient_fetch_budget_exhausted`

A code outside this list usually means something needs fixing, and the entry's `error` describes it. More codes may be added. Only Claude Enterprise organizations without HIPAA readiness enabled can use the Plugins API.